Listing threads, retrieving one, listing its past events and streaming it are all `GET` requests in Claude Managed Agents (beta), where a thread is one subagent's event stream within a multiagent session. Those four calls are ListThreads, GetThread, ListThreadEvents and StreamThreadEvents. The fifth thread operation archives a thread with `POST /v1/sessions/{session_id}/threads/{thread_id}/archive`, and its name is ArchiveThread.